**A morning report that can stay silent**

Teams wanting a start-of-day summary from Anthropic's On-Call Kit can switch on a report drawn from the open incident records, `lessons.md` and `paging-log.md`. On a day with genuinely nothing to report, no post appears. This is the morning sitrep, which stays off unless the team enables it in ONCALL.md. The same policy file also schedules a weekly handoff, for which the team picks both the timing and the channel it is posted to.